A tech lead notices that each developer on her mobile team explains the same things to Claude Code, Anthropic's agentic coding tool: how the repository is organized, how to set up the environment and which quirks the project has. She wants that knowledge written down once.

A CLAUDE.md file is made for this. CLAUDE.md files document repository conventions, environment setup and project-specific behaviors. Anthropic's article "How to scale agentic coding across your engineering organization" says their value grows when they are shared systematically across teams.

The article also explains how to share one. Checking a CLAUDE.md file into the repository root means everyone working on the project inherits the same configuration and context automatically. It recommends updating the file when architectural decisions change or new patterns emerge, and including those updates in pull requests alongside code changes.